Enterprise Frontier Safeguards (EFS) has not left beta. For companies on Claude Platform, Claude Platform on AWS, and Claude Models on Google Cloud (Anthropic managed), it is available under their agreement with Anthropic. Examples of such agreements are the Internal use only terms, the Commercial Terms of Service (https://www.anthropic.com/legal/commercial-terms), and the Service Specific Terms (https://www.anthropic.com/legal/service-specific-terms).